**Q:** I've been assuming the Usage and Cost Analytics API can't tell one claude.ai project from another. Still true?

**A:** No. For a Claude Enterprise organization, the Usage and Cost Analytics API can break down usage and cost by claude.ai project, by project tag, or by both in one report. A project tag is a label on a project with a key, such as `cost_code`, and a value, such as `CC-4410`. Group by project to track spend per project, by tag to track it per cost code, or by both to see each project's spend next to its code. The feature is in beta, and its beta header is `analytics-usage-cost-2026-08-24`.